Before a DMCA §512(c)(3) takedown notice is drafted, four questions come first: what the copyrighted work is, what the infringing material is and where it is located, whether the matter clears the fair-use gate, and whether the sender holds a good-faith belief that the use is unauthorized. In that sequence they make up Steps 1 through 4 of send mode in the takedown skill of the ip-legal plugin, found in Anthropic's claude-for-legal repository and invoked as follows:

```
/ip-legal:takedown --send
```